**Our backend jobs create sessions with the server API key, while staff come in through single sign-on. How does my callback branch on the two?**

Look at `principal` in the request body. When a self-hosted Claude Managed Agents server uses the `oauth_exchange` supplier, it tells your assertion callback which caller created the session.

A session created with the server API key arrives with fixed values:

```json
"principal": {"issuer": "cma", "subject": "server"}
```

A session created by a single sign-on caller has that caller's `issuer_url` as `issuer` and the caller's subject as `subject`:

```json
"principal": {
  "issuer": "https://login.example.com/oauth2/default",
  "subject": "00u1a2b3c4d5e6f7g8h9"
}
```

Your backend jobs therefore match the first form, and a staff member's session matches the second.